**Forum thread: "My IDE offers two classes called BatchCreateParams"**

*Question.* I am using the Claude Java SDK to send a Message Batch (many Messages API requests processed asynchronously). Auto-import shows `BatchCreateParams` twice. Is one of them a duplicate?

*Answer.* They are two separate classes, one for each way of reaching the batches API. The class name cannot tell you which is in use; the import line settles it. Look at the call that receives the params and pick the package that mirrors it:

```java
// for client.messages().batches()
import com.anthropic.models.messages.batches.BatchCreateParams;

// for client.beta().messages().batches()
import com.anthropic.models.beta.messages.batches.BatchCreateParams;
```

Keep only the line that fits your call. The beta path is meant for batches that need a beta feature.

*Follow-up.* I expected the beta version to have `Beta` in its class name. Did I miss a class?

*Answer.* No. Params classes for batches are not renamed. `com.anthropic.models.beta.messages.batches` contains `BatchCreateParams` and `BatchResultsParams` under their ordinary names, and these are the ones that accompany the beta client path.

*Follow-up.* Where does `BetaMessageBatch` come from, then?

*Answer.* The prefix is applied to what comes back. With `client.beta().messages().batches()`, a batch is a `BetaMessageBatch` where the standard path gives a `MessageBatch`, and each per-request result is a `BetaMessageBatchIndividualResponse` where the standard path gives a `MessageBatchIndividualResponse`. When you read a Java file, a `Beta` type on a result shows the path at a glance, while a params type sends you up to the imports.